The Model Context Protocol (MCP) server that Omar maintains for a warehouse inventory system checks a caller's credentials once, during the opening handshake, and trusts later calls on that connection. He is now adding support for the handshake-free protocol version and is about to delete that opening code.

Deleting it alone would remove his only check. Under MCP proposal SEP-2575, "Make MCP Stateless" (created 2025-06-18, status Final), there is no session handshake, so every request must be independently authenticated and authorized. Implementations MUST ensure that authentication is not bypassed by the removal of the initialization phase.

Omar moves both checks, who is calling and what that caller may do, so that they run for each request. Beyond per-request authentication, the proposal says that it introduces no additional security concerns. It is a historical record of the accepted design, and the current MCP specification is authoritative.